**Genies**

Genies are Workato's own AI agents. The roadmap described in Anthropic's Workato case study included enabling Genies to consume MCP servers, which connect agents to business systems, and to be exposed as MCP servers themselves. The intended result was composable architectures where specialized agents become building blocks for complex workflows. This was presented as planned work, part of expanding how Claude and other AI agents can interact with Workato's platform.